**Q: Is `msg.content[0].text` good enough for reading the reply in a Claude Message Batch result, or is there a safer Python idiom?**

Select the block by its type rather than by its position. `msg.content` holds content blocks, each with a `type`, and indexing with `[0]` assumes that a text block exists and comes first. This pattern makes neither assumption:

```python
for result in client.messages.batches.results(batch.id):
    if result.result.type == "succeeded":
        msg = result.result.message
        text = next((b.text for b in msg.content if b.type == "text"), "")
        print(f"[{result.custom_id}] {text[:100]}")
```

The generator keeps only blocks whose `type` is `"text"`, and `next()` takes the first of them. The second argument, `""`, is the fallback: a succeeded message with no text block yields an empty string. Only the first text block is returned, so any later ones are ignored.